**My cleanup script greps repos and prompts. Is that enough coverage?**

*It looks for `ANTHROPIC_API_KEY` and `sk-ant-` in the files, repositories, agent prompts, and deployments that our `limited` Managed Agents sessions use. I left vaults out on purpose.*

Add them back. When you clear Claude keys out of a `limited` cloud sandbox in Claude Managed Agents (beta), vault credentials are in scope. A key from the session's organization (the one that runs the session) or from an organization on your trusted list should be removed even when a vault holds it, and its remaining calls moved out.

Make calls that save vault credentials from your own machine, CI, or servers. Don't archive or delete a vault or credential from the sandbox to replace it: if that succeeds, the old credential is unusable even if saving its replacement fails.